# Keyboard questions about Claude Code in JetBrains IDEs

**Which keys open Claude Code from the editor?**
With the Claude Code plugin installed, Mac users press `Cmd+Esc`, and Windows and Linux users press `Ctrl+Esc`. Clicking the Claude Code button in the UI opens it too.

**How do I point Claude Code at a file?**
Use the file reference shortcut: `Cmd+Option+K` on Mac, `Alt+Ctrl+K` on Linux or Windows. It inserts a reference like `@src/auth.ts#L1-99`.

**Why doesn't ESC stop what Claude Code is doing?**
The fix is in the IDE's terminal settings, where Escape is tied to moving focus. Go to **Settings → Tools → Terminal** and make one of two changes:

- Uncheck "Move focus to the editor with Escape".
- Click "Configure terminal keybindings" and delete the "Switch focus to Editor" shortcut.

Apply the change, and ESC can then interrupt Claude Code operations in the JetBrains terminal.

**Can Option+Enter be used for multi-line prompts?**
Yes, but only on macOS. The plugin's settings, found under **Settings → Tools → Claude Code [Beta]**, include **Enable using Option+Enter for multi-line prompts**. The setting requires a terminal restart.

**What if the Option key gets captured when I don't expect it?**
Two steps are needed. Turn off **Enable using Option+Enter for multi-line prompts** in the plugin settings, and clear the **Use Option as Meta key** checkbox in **Settings > Tools > Terminal**. Restart the terminal afterward.